**Send file content and the 64 MiB frame limit in Inference hooks**

**Send file content** is the Inference hooks setting that puts the uploaded file into file frames, the requests sent to an AI security server under the beta file checks. Inference hooks are for Claude Enterprise organizations. No frame of any kind exceeds 64 MiB, and requests aren't compressed. Before an Owner turns **Send file content** on, the server must accept request bodies up to that limit. Otherwise, an Owner must lower **Largest file size (MB)** so that file frames stay under what the server accepts.